**Q: What's the layout inside the ZIP of a multi-file Artifact, and how can I tell whether I received the whole archive?**

When the Compliance API's Download Code Artifact Content endpoint returns a version's files as a ZIP (with `multi_file_format=zip`), the archive holds one top-level folder, named for the Artifact:

```
<top-level folder>/
    files.json
    files/
```

`files.json` is the index, and `files/` contains the version's files that the archive includes. An archive that holds no file has no `files/` folder.

The index is written last, which makes it your completeness check: treat the archive as incomplete if it cannot be opened or has no `files.json` in its top-level folder. This check doesn't apply to the ZIP of a Claude Doc or a Claude Sheet, which never contains `files.json`.